**Choosing how to pass trace context to the Claude API: SDK tracing or manual injection**

To nest the Claude API's OpenTelemetry spans under your application's spans, each request must carry your trace context in the W3C `traceparent` header. Your HTTP client decides the method.

**If you call Claude with the Anthropic SDK,** set up SDK tracing and place the call inside your own span. In Python, that means calling `client.beta.sessions.events.send(session.id, events=[...])` within `with tracer.start_as_current_span("summarize_issues"):`, where `tracer` comes from `trace.get_tracer("my-service")` and `session` is an existing Managed Agents session. Your span becomes the parent of the SDK span, which is the parent of the API span. Export them all to one observability platform so it can assemble a single trace.

The SDK relies on two parts of your OpenTelemetry setup. Your propagator writes the header, and your sampler sets its sampled flag. An application on B3, or any propagator other than W3C trace context, also needs the W3C trace context propagator.

**If you use any other client,** copy the active span's context into the headers yourself. This Python example sends a user message to a Managed Agents session, with the beta header:

```python
import os
import httpx2
from opentelemetry.trace.propagation.tracecontext import TraceContextTextMapPropagator

headers = {
    "x-api-key": os.environ["ANTHROPIC_API_KEY"],
    "anthropic-version": "2026-10-21",
    "anthropic-beta": "managed-agents-2026-04-01",
    "content-type": "application/json",
}
TraceContextTextMapPropagator().inject(headers)

httpx2.post(
    f"https://api.anthropic.com/v1/sessions/{os.environ['SESSION_ID']}/events",
    headers=headers,
    json={
        "events": [
            {
                "type": "user.message",
                "content": [{"type": "text", "text": "List yesterday's failed builds"}],
            },
        ],
    },
)
```

The `inject` call comes before the POST and reads the current span. The same step applies when creating a session.